# Reference notes: hiring and planning features of Anthropic's HR Plugin

These entries describe parts of the HR Plugin in Anthropic's `anthropics/knowledge-work-plugins` repository. Commands begin with a slash and are invoked by the user. Skills are domain knowledge that Claude uses automatically. Integrations are optional MCP connections to outside tools.

## Commands

| Command | You provide | You receive |
|---|---|---|
| `/draft-offer` | Role, level, location, comp details | An offer letter draft with compensation details, start date, terms, equity breakdown and benefits summary |
| `/onboarding` | New hire's name, role, team, start date | Onboarding checklist, first-week calendar, tool access list, buddy assignment template |

## Skills

- `org-planning` handles headcount planning, org design and team structure optimization.
- `recruiting-pipeline` tracks and manages recruiting through the source, screen, interview and offer stages.
- `interview-prep` produces structured interview plans, including competency-based questions, scorecards and debrief templates.
- `compensation-benchmarking` measures base, equity and total comp against market data.
- `people-analytics` examines workforce data such as attrition trends, engagement signals and diversity metrics.

## HR-specific integrations

The plugin's README names three HR-specific categories, each with example tools.

- **HRIS** connections, such as Workday, BambooHR and Rippling, enable employee data, org structure and PTO balances.
- **ATS** connections, such as Greenhouse, Lever and Ashby, enable the candidate pipeline, interview schedules and offer tracking.
- **Compensation** connections, such as Pave and Radford, enable market benchmarks and comp band data.

Every supported integration is listed in the plugin's `CONNECTORS.md` file.